**Measuring computer-use or advisor traffic for thinking breaks**

Some captured traffic stays on its current model when counting `thinking` blocks broken by history edits, provided that model runs the preserved-thinking check. This applies to requests carrying the `computer_20251124` tool on any platform but Amazon Bedrock, and to requests whose advisor is neither `claude-fable-5-2` nor `claude-mythos-5-2`. Conversion of the capture cannot help, since both kinds of request draw a 400 from the model they would otherwise be replayed on, Claude Fable 5.2.